# Worked example: routing Claude Desktop on 3P to Bedrock through a proxy

A team runs Claude Desktop on 3P against Amazon Bedrock through its own gateway proxy and wants the priority service tier. The app gets its configuration from a bootstrap server, whose address is in `bootstrapUrl`. The hostnames are illustrative.

| Key | Value | Since |
| - | - | - |
| `inferenceBedrockRegion` | The AWS region of the team's Bedrock runtime endpoint | 1.2581.0 |
| `inferenceBedrockBaseUrl` | `https://proxy.example.com` | 1.2581.0 |
| `inferenceBedrockServiceTier` | `priority` | 1.5186.0 |

**Region.** The string in `inferenceBedrockRegion` (**AWS region**) names the region for the Bedrock runtime endpoint.

**Base URL.** `inferenceBedrockBaseUrl` exists for gateway proxies and VPC endpoints. It starts with `https://`, continues with the host, and ends with a path only if the host needs one. Had the team used one of Amazon's Bedrock Mantle hosts, the URL would need `/anthropic`.

**Tier.** The enum value travels as a request header:

```
X-Amzn-Bedrock-Service-Tier: priority
```

The other accepted value is `flex`. Leaving the key unset gives on-demand.

**A problem on rollout.** The bootstrap server lives at `https://config.example.com`, and Claude Desktop drops the base URL it delivers. The key is origin-pinned: a URL from a bootstrap server has to share the origin of `bootstrapUrl`, and `proxy.example.com` does not. The team has three ways out:

1. Serve the proxy from the same origin as `bootstrapUrl`.
2. Set `bootstrapOidc`, which removes the limit.
3. Move the value to an MDM profile, the local configuration file or the Enterprise Admin Console, where pinning doesn't apply.

With the first two options the URL still arrives by bootstrap, so by default it needs the user's approval unless machine-scoped device management set the server's address.